A travel-planning service in PHP makes ordinary Claude calls, uses the SDK's tool runner and also calls Managed Agents. Its API key isn't scoped to one workspace. The team wants one default workspace everywhere, with an exception for a nightly report.

In the Claude API PHP SDK, a client middleware (a function that handles each outgoing request) can set the `anthropic-workspace-id` header, and that header reaches the tool runner and the Managed Agents methods too.

```php
use Anthropic\Client;
use Psr\Http\Message\RequestInterface;
use Psr\Http\Message\ResponseInterface;

$workspaceMiddleware = function (RequestInterface $request, callable $next): ResponseInterface {
    if (!$request->hasHeader('anthropic-workspace-id')) {
        $request = $request->withHeader('anthropic-workspace-id', 'wrkspc_...');
    }

    return $next($request);
};

$client = new Client(requestOptions: ['middleware' => [$workspaceMiddleware]]);
```

For the nightly report, the developer passes `workspaceID:` on that `create()` call. A value given on an individual call takes precedence over the middleware's header, so no second client is needed.